**Q: When Claude researches an account through the Common Room plugin, how is it supposed to report lead scores, and where do the RoomieAI answers come from?**

The account-research skill reads both from properties of the account's Organization record. The `leadScores` property returns one entry per configured score, in this shape:

```
{scoreId, score, percentile}
```

Claude is told to report the raw score or the percentile, never a label, so you should see the number itself.

RoomieAI research answers live in the `researchResults` property. Each answer carries its `promptName`, and the `isPrimaryPrompt` field marks which one is the primary account summary. A question such as "What signals is this account showing?" requests both properties.